**Q: First time defining a tool for Claude. One parameter is optional, and I'd like to demonstrate calls both with and without it. How is that written?**

A: Use `input_examples`, an array of example input objects that sits next to `name`, `description` and `input_schema` in a Claude API tool definition. No beta header is needed.

```json
{
  "name": "get_weather",
  "description": "Get the current weather for a location",
  "input_schema": {
    "type": "object",
    "properties": {"location": {"type": "string"}, "unit": {"type": "string", "enum": ["celsius", "fahrenheit"]}},
    "required": ["location"]
  },
  "input_examples": [{"location": "San Francisco, CA", "unit": "fahrenheit"}, {"location": "New York, NY"}]
}
```

Here `location` is required, so both examples include it. The optional `unit` appears only in the first one. Check every example against `input_schema` yourself, since the API doesn't always reject an invalid one.